A financial analyst wants Claude to build interactive charts, and her firm's network team asks which outside servers those charts pull code from. The team worries that the answer is "anywhere on the internet."

The set is fixed. Artifacts in Claude Desktop and claude.ai can load JavaScript libraries, for example React or a charting package, from these six hosts only:

```text
cdnjs.cloudflare.com
cdn.jsdelivr.net
cdn.tailwindcss.com
code.jquery.com
unpkg.com
cdn.plot.ly
```

No other external host can supply a library to an artifact, so the network team has a complete list to review. Allowing these hosts lets library-based artifacts work. Blocking them breaks whatever part of an artifact depends on a library, with no fallback, and any such block should reject requests quickly.